**`reasoning_effort` as an example of a silently ignored field**

`reasoning_effort` can be included in a request to Claude's OpenAI SDK compatibility layer, but the layer ignores it. It belongs to a wider pattern: certain unsupported inputs have a documented 400 error, while most other unsupported fields are dropped with no error at all. A successful response therefore shows that the request was accepted, and it leaves open whether each field was applied.